ISO 3166-1 alpha-2 and IANA time zone IDs are the two standards that the Claude API web search tool expects inside `user_location`, the parameter that localizes results. The `country` field takes the two-letter ISO code, and the API rejects an unsupported code with a 400 error. The `timezone` field takes an IANA ID, for instance `America/Los_Angeles`.

```json
"user_location": {"type": "approximate", "country": "US", "timezone": "America/Los_Angeles"}
```